Anthropic Human Review can come back on when an admin moves a workspace off its customer-owned bucket in the Claude Console, depending on the option chosen. The same choice ends the workspace's use of Enterprise Frontier Safeguards (EFS, in beta). If the Data retention page won't let you pick that option, the organization's policy for new workspaces is what must be changed beforehand. The option with these properties is the **Anthropic managed** card.